`CLAUDE_CODE_WORKFLOW_SUBAGENT_MODEL` is an environment variable that Claude Code gained in version 2.1.296 on October 9, 2026. It puts every workflow agent on a single model. Its reach stops at workflow agents: other subagents are not switched over and continue to run on the models they already have.